# Code review: a retry rule for Claude API errors

A teammate submitted this Python helper for a client that calls the Claude API over raw HTTP. It decides whether to resend a failed request.

```python
def should_retry(status):
    return status in (409, 429, 500, 529)
```

**Comment on 409.** A `conflict_error` means that the request clashes with the resource's current state, perhaps because someone modified it concurrently or because a value that must be unique is taken. The conflict should be resolved first and the request retried afterward. This helper skips the first half.

**Comment on 429.** Not every 429 clears after a short wait. When the organization reaches its usage tier's monthly spend cap, the response lacks `retry-after` and each new attempt fails until access resumes. The error code distinguishes this case from a rate limit, so the helper needs more than the status.

**Comment on 500.** An `api_error` is an unexpected fault inside Anthropic's systems. The response may carry an `x-should-retry` header, and a value of `false` means do not retry. Pass the headers in:

```python
def should_retry_500(headers):
    return headers.get("x-should-retry") != "false"
```

Log the request ID as well, because support needs it if the error persists.

**Comment on 529.** Retrying later fits `overloaded_error`, which is a temporary overload and can follow heavy traffic across all users. The same status can mean that the API cannot compile your JSON output schema at the moment, and a later retry is the remedy there too.

**Comment on streams.** A status check misses errors in streaming responses, which use server-sent events (SSE). A failure can arrive after the 200, as an error event inside the stream, and must be handled where the stream is read.